**First agent eval on the Claude API here. I wrote the tasks and the grader. Is there anything to verify about the sandbox itself before I trust the scores?**

Yes: confirm that the environment really has what each task requires, namely its dependencies, its fixtures and any services it must reach. If a package is missing and a case therefore fails for every variant you compare, that case measures the environment rather than the model. One distinction matters while you check. Some tasks contain deliberate obstacles that the agent is meant to deal with, and those are different from accidental gaps. For each missing piece you find, work out whether it was intended or is a hole in the setup.